An engineering manager is splitting up next sprint's work on his team's Zoom integration. One ticket reads only "update the library," and he wonders whether it covers everything that could change. The rivet-sdk skill in the Zoom plugin, a partner-built Claude plugin in Anthropic's knowledge-work-plugins repository, suggests a wider scope. It treats an upgrade of Rivet, the `@zoom/rivet` package, as three parallel checks:

1. `@zoom/rivet` package release changes
2. Underlying Zoom API and event payload changes
3. Marketplace app config and scope changes

Only the first of these concerns the package itself. The second looks at the Zoom API beneath it and the data carried in events, and the third looks at the app's Marketplace configuration and scopes. The manager's ticket covered one check of three, so he can add tickets for the other two and run them side by side.